**`GET /v1/compliance/organizations/{org_uuid}/user_preferences`**

This endpoint belongs to Anthropic's Compliance API. It lists the personal preferences of an organization's members, and Anthropic's documentation titles the operation "List organization members' personal preferences." The HTTP method is GET, and the path includes the placeholder `{org_uuid}` between the `organizations` and `user_preferences` segments. Anthropic marks the endpoint as being in beta.

```
GET /v1/compliance/organizations/{org_uuid}/user_preferences
```